A volunteer is reviving a trivia bot that a community radio station shelved in mid-2024. Back then it called a Claude 1 model for questions and a Claude Instant model for scoring answers. Now every call to the Claude API fails, and she wants to know when things changed.

Anthropic's deprecation history gives two dates. On September 4, 2024, Anthropic notified developers using the Claude 1 and Claude Instant models that retirement was coming. The retirement itself followed on November 6, 2024. A retired model is no longer available for use, so requests to it fail; on the Claude API, the Messages API returns a 404 `not_found_error`.

The fix is to change the model ID in both calls. For both families, Anthropic recommends `claude-haiku-4-5-20251001`. She should then test the bot's questions and scoring with that model.